Priya runs the website for a furniture retailer, and her support team wants customers to be able to chat or start a video call with an agent without leaving the product page. She uses Claude with the partner-built Zoom plugin from Anthropic's knowledge-work-plugins GitHub repository and wonders which part of it deals with this.

The relevant piece is the skill named `contact-center/web`, which covers the Zoom Contact Center SDK for Web. Its description lists four uses: web chat, video and campaign embeds; engagement event handling; app-context integrations; and Smart Embed `postMessage` workflows. Priya's chat and video embed falls under the first of these. The skill file lives at `partner-built/zoom-plugin/skills/contact-center/web/SKILL.md` and points to the official Zoom documentation at https://developers.zoom.us/docs/contact-center/web/ and its SDK reference at https://developers.zoom.us/docs/contact-center/web/sdk-reference/.